**What the controller install script does, step by step**

A cautious administrator at a publishing house never runs a shell script against his cluster until he knows what it fetches. He also works from a minimal jump host and doubts that it has the right tools. The script is `install-agent-sandbox.sh`, which installs the Agent Sandbox controller for self-hosted Claude Managed Agents sandboxes on clusters other than GKE.

It works in this order:

1. It downloads the manifest of the Agent Sandbox release.
2. It refuses the manifest if its SHA-256 is not the recorded one.
3. It applies the manifest with the controller's image pinned by digest.
4. It waits up to three minutes for the controller to start.

The jump host needs `kubectl`, `curl`, `awk`, `mktemp`, `tr`, and either `sha256sum` or `shasum`. Once those are present, he runs it as a cluster administrator:

```sh
sh sandboxes/kubernetes/install-agent-sandbox.sh --context CONTEXT
```